A freelance web developer has an empty folder open and wonders which files he must create so that Claude can pick up his instructions in a Claude Code plugin. The skill-development skill in Anthropic's plugin-dev toolkit sets out the anatomy of a skill, a self-contained package that extends Claude's capabilities. Only one file is required, `SKILL.md`. It must contain YAML frontmatter with two required fields, `name` and `description`, and it must contain Markdown instructions.

Everything else is optional and falls under bundled resources, kept in three subdirectories:

```
skill-name/
├── SKILL.md (required)
├── scripts/
├── references/
└── assets/
```

`scripts/` holds executable code, `references/` holds documentation loaded into context as needed, and `assets/` holds files used in output. The developer can therefore start with `SKILL.md` alone, since the three subdirectories are not required.